No beta label is attached when a Messages API request to Claude is declined by a safety check on a cloud platform. Whether the call goes through Microsoft Foundry (hosted on Azure or on Anthropic), Claude Models on Google Cloud (Google managed or Anthropic managed), Claude Platform on AWS, Amazon Bedrock (bedrock-runtime) or Amazon Bedrock, the feature is marked Available. Its name is classifier refusals, and it shows up as an HTTP 200 response whose `stop_reason` is `refusal`. What needs checking per platform is the set of models, which varies.